The `capabilities/knowledge_graph` directory of Anthropic's claude-cookbooks GitHub repository holds the Knowledge Graph Construction with Claude guide, and its README lists three items. `guide.ipynb` is the main tutorial notebook. `data/` contains gold-standard triples that are used for evaluation. `evaluation/` contains scripts that score precision and recall. The instructions for evaluation are given separately, in `evaluation/README.md`.